A developer will guess at whatever a handoff leaves unspecified, so everything should be specified. A spacing should also be written as a design token such as `spacing-md` rather than as a value such as `16px`. Anthropic's design plugin states these two rules as "Don't assume" and "Use tokens, not values". They are principles one and two of the `design-handoff` skill in the anthropics/knowledge-work-plugins repository on GitHub.